A toy manufacturer's platform developer is building a cheat sheet for the Kubernetes install that lets Claude query mold-tooling records, and she has five long commands that look nearly identical.

They are one pattern. Every Helm log command for checking a Claude Enterprise MCP tunnel selects the gateway pods by label and names a container, `tunnel-client` or `mcp-proxy`, after `-c`:

```bash
kubectl -n mcp-tunnel logs -l app.kubernetes.io/component=gateway -c tunnel-client --prefix --tail=-1
kubectl -n mcp-tunnel logs -l app.kubernetes.io/component=gateway -c mcp-proxy --prefix --tail=-1
```

Individual checks then add a `--since` window, a `grep`, or both. Unless a step says otherwise, Helm commands assume `values.yaml` and the name `mcp-tunnel`. If her install goes by another name, that name replaces `mcp-tunnel` in each step and command for it, and this extends to any linked instructions she follows.